`data.user_profile_id` in a `user_profile.program_status_updated` webhook event names the user profile to look at. On every such event, delivered through organization webhooks on Claude Platform, the platform retrieves that profile and acts on its `programs.efs` (`Programs.Efs` in C# and Go), the customer's Enterprise Frontier Safeguards status. The retrieved status can be newer than the event. If the retrieval returns a 404 error, the user profile was deleted.